`CODE_OF_CONDUCT.md` in Anthropic's GitHub repository anthropics/claude-for-legal gives two ways to report unacceptable behavior that a person experiences or witnesses. One is to contact a project maintainer directly through GitHub. The other is to open an issue, which applies if the report does not need to be private. The document states that all reports "will be reviewed promptly and treated as confidentially as the reporting channel allows."